**Eight combinations, no failed request**

Eight cases result from crossing four kinds of mid-conversation model change with two settings, and as of 2026-09-03 all eight return 200 on the Claude API when `thinking` blocks are replayed. The four changes are moving up to a newer model, moving down to an older one, leaving and returning (a round trip), and moving down while also editing the conversation. The two settings are the `"drop_block"` and `"error"` modes of `prefix_mismatch_behavior`. Anthropic's Preserved thinking documentation page carries the current rule.